**Policy helpers and the Code Mode block**

A policy helper, set in an MDM policy or managed settings file, outputs `managedSettings` objects for Claude Code, and those objects need their own copy of the Code Mode block. Code Mode is the experimental feature in which Claude writes JavaScript to make tool calls. To block it across an organization, put `CLAUDE_CODE_EXPERIMENTAL_CODE_MODE` with the value `0` in the policy's `env` block. If the policy sets a helper, also add the variable to the `env` block of each `managedSettings` object that the helper already outputs.